**When a supported claim gets flagged anyway**

A survey confirms a figure of 12,400, yet the fact-check may object that nothing establishes an earlier baseline for the word "grew". One run of the Claude Cookbook investor-update example might confirm such a claim and another might flag it. Neither outcome signals a fault. Reviewing an overly strict flag takes a person a minute, whereas letting a weak claim through damages credibility with investors. This strictness comes from the skeptic pass, the adversarial stage of the Claude Code dynamic workflow in which agents try to refute each confirmation.